**Timeline of one calendar row in canva-creator's design stage**

Stage 3 of the canva-creator skill, part of Anthropic's small-business plugin, generates Canva designs for social posts. This is the order it prescribes.

**Before the first row.** Claude re-reads the posting calendar and drops every row whose `Path` is not `Canva (social)`, so email rows never enter the stage. The template is resolved once for the session unless the calendar mixes asset types. Canva Enterprise accounts use `GET /v1/brand-templates` filtered by asset type. Pro/Teams accounts use `GET /v1/designs?ownership=any&query={template name}`, and the owner confirms one of the top 3 results.

**Generate.** The row gets 3 candidate designs, or the number chosen at pre-flight.

**Verify.** An autofill job counts as successful when `GET /autofills/{job_id}` returns `status == "success"` and `result.design.id` is present. A `JOB_FAILED` result sends Claude to `job.error.message` to fix the field values or asset IDs, followed by one retry. The session's first `RATE_LIMIT_EXCEEDED` means a 60-second wait and one retry of that candidate.

**Export.** Each successful candidate becomes a permanent PNG. Over REST, Claude calls `POST /v1/exports` with `format.type: "png"`, polls `GET /v1/exports/{job_id}` until it succeeds, and captures `urls[0]`. With the Canva MCP, the `export-design` tool takes the design ID instead. These URLs are embedded in previews and later attached to the HubSpot post.

**Check and retry.** Claude looks at each exported image and regenerates the candidates that fail.

**Present and wait.** The candidates are shown to the owner, who picks one for the post. Only after that pick does the loop move on to the next row.